Claude Science, Claude Code, Claude for Microsoft 365, Claude in Chrome, and the Claude add-ins for Google Docs, Google Sheets, and Google Slides have their transcripts returned by the Compliance API local session endpoints. These are sessions on users' machines, and they are captured while users are signed in with their Claude Enterprise account. Cowork sessions on users' machines are returned by the same endpoints.